**Sticky routing: scope, duration and purpose**

Sticky routing belongs to server-side fallback, the beta Claude Messages API feature that reruns a refused request on a fallback model. Its scope is the conversation in which a fallback has already run. Its duration is about 1 hour. During that time, later requests in the conversation can bypass the requested model and be sent directly to the fallback model. The purpose is to save an attempt that is likely to be declined.